For a voice-over script generator in C#, the backup model is configured with its own `thinking` and `output_config` settings. In non-streamed tests the settings take effect. In the streaming editor view, they seem to vanish.

This is a language difference in the Claude SDKs' beta client-side fallback middleware, named `BetaRefusalFallbackHandler` in C#. The middleware retries a refused request using an entry from the fallback list, starting from the original request each time. On a streamed retry, the C#, TypeScript, Java, and Ruby SDKs apply only the entry's `model` and `speed`. Other entry fields are not applied.

The Python, Go, and PHP SDKs apply every entry field when streaming. The gap matters because the middleware doesn't adjust settings for the fallback model: an effort level that model doesn't support returns its 400 error, and a streamed C# retry can't override it through the entry's `output_config`.